**`CLAUDE_CODE_OAUTH_TOKEN`: plans and generation**

`CLAUDE_CODE_OAUTH_TOKEN` is a repository secret for the Claude Code GitHub Action. It contains an OAuth token that authenticates workflow runs with a Claude subscription instead of an API key. The option is available on five plans: Pro, Max, Ultra, Team, and Enterprise. The token comes from a command run locally:

```bash
claude setup-token
```

The generated token is tied to the subscription of the person who ran that command.